A team subtitling documentary films shows a gauge in its admin panel: tokens left as a share of the token allowance. Since the developer began evaluating Claude with the panel's OpenAI TypeScript SDK code, the gauge has a numerator but no denominator. The remaining count arrives, while the allowance read from `x-ratelimit-limit-tokens` is missing.

The header name is the cause. The Claude API's OpenAI SDK compatibility layer, which lets an official OpenAI SDK call Claude models for testing, does not return `x-ratelimit-limit-tokens`. The token limit is found in the `x-ratelimit-tokens` header.

To repair the gauge, the developer divides the value of `x-ratelimit-remaining-tokens`, which is fully supported, by the value of `x-ratelimit-tokens`. The request limit is renamed in the same way: it arrives in `x-ratelimit-requests`, and `x-ratelimit-limit-requests` is not returned.